`Content-Encoding: gzip` is the header that the Claude API sets when it sends gzip-compressed OpenTelemetry spans to a destination, the OTLP endpoint that an organization configures. Compression has a fallback. If the endpoint answers a compressed request with a `400`, `406`, `415` or `422` response, the API sends the same spans again right away without compression. It then usually leaves that destination's later requests uncompressed for about a day.